**Q: New to plugins here. To use Frontend Design with Claude, do I need to invoke it by name each time?**

No. According to the Claude marketplace listing for the Frontend Design plugin, its skill activates automatically when you ask Claude to build a frontend interface, so an ordinary request is enough. The listing suggests trying prompts like these:

- "Create a dashboard for a music streaming app"
- "Build a landing page for an AI security startup"
- "Design a settings panel with dark mode support"

None of these three example prompts mentions the Frontend Design plugin. Each one simply describes the interface to be built: a dashboard, a landing page or a settings panel.